After months of experiments with connecting Claude to test services, Ingrid finally wants to add the production OAuth 2.0 server. The Claude Tag dialog stops her: "This organization has reached its limit of 5 registered gateways, which includes token endpoints".

The fix is on the same **Federated agent access** page, under **Claude Tag** in the admin settings sidebar. Ingrid opens the **Gateways** table, finds a row nobody uses, and removes it. Then she connects the authorization server, the OAuth 2.0 server that exchanges Claude's identity token for an access token. Her old experiments are a good place to look: when an authorization server is removed from the **Authorization servers** table, its audience address stays registered as a gateway and keeps holding a place until its **Gateways** row is removed as well.